**Load-testing an MCP server with several sessions, churn or fan-out**

Load tests in the MCP Inspector can exercise notification fan-out, session churn and multiple sessions, and each topic has flags of its own that are added to a `--load` command. For notification fan-out, use `--load-subscribe`, `--load-subscribers` and `--load-subscribe-wait`. Session churn is set up through `--load-churn` and `--load-churn-calls`. A run over multiple sessions uses `--load-connections`.